`build-zoom-phone-integration` is a reference skill for Zoom Phone, invoked as `/build-zoom-phone-integration`. It ships in the partner-built Zoom plugin for Claude, which lives in Anthropic's knowledge-work-plugins GitHub repository at `partner-built/zoom-plugin/skills/phone/SKILL.md`. Its description says to use it after routing to a phone workflow, when the work involves implementing OAuth, Phone APIs, webhooks, Smart Embed events, URI schemes, CRM or CTI dialers, or call handling automation.